A store can end up with two conflicting blocks of product structured data if new markup is added without looking first, since most store platforms already generate `Product` schema. Avoiding that conflict is why Claude checks the existing markup before it adds a block. The instruction is part of the catalog refresh reference in the seo-ai-visibility skill, one of the skills in Anthropic's small-business plugin from the knowledge-work-plugins repository.